**`forceLoginMethod` set to `"console"` and Claude Desktop**

`forceLoginMethod` set to `"console"` in Claude Code's managed settings doesn't stop people from running local Code tab sessions in Claude Desktop with a claude.ai account. Setting `forceLoginOrgUUID` in those same managed settings to Claude Console organization IDs only goes further: such sessions no longer start. People can still use Chat with the claude.ai account, though. Stopping both the local sessions and Chat requires moving the whole app to a third-party (3P) deployment with Claude Console sign-in.